The `cold-start-interview` skill in Anthropic's claude-for-legal law-student plugin walks through five parts, numbered from zero:

- Part 0 asks who is using the plugin (student vs. grad vs. other) and what is connected, including document storage availability.
- Part 1 covers where you are.
- Part 2 covers how you learn: drill-me vs explain-to-me.
- Part 3 sorts out strong/shaky/avoid.
- Part 4 is the materials intake.